**Delete propagation: three values**

Delete propagation is the `EnvironmentWorker` option, in self-hosted Claude Managed Agents (beta), that governs whether a file removed in the sandbox is also removed from the memory store. Python names it `memory_sync_deletions`, TypeScript `memorySyncDeletions` and Go `MemorySyncDeletions`.

- `"enabled"`, the default, deletes from the store after a later sync confirms the file is still gone.
- `"log_only"` performs identical checks and merely logs what would be deleted, which helps in auditing before trusting `"enabled"`.
- `"disabled"` never deletes from the store.

No value changes uploads or downloads. Go offers `environments.MemorySyncDeletionsEnabled` (zero value), `environments.MemorySyncDeletionsLogOnly` and a `Disabled` variant.